# Troubleshooting: the host is allowed or local, but a sandboxed command can't connect

These entries apply to Claude Code with Bash sandboxing on, where Claude's shell commands reach hosts through the sandbox network proxy.

**Symptom: `Network is unreachable`, `Could not resolve host`, or `Operation not permitted` from `ssh`, `dig`, or a database client.**
Cause: plain `ssh`, `dig`, and most database drivers ignore the sandbox network proxy, so their connections fail even when the host is allowed.
Fix: add a pattern that matches the command to `sandbox.excludedCommands`. A matching command can run unsandboxed, with the same access to files and hosts that you have, so keep the pattern narrow.

**Symptom: a server on localhost is unreachable on macOS.**
Fix: set `sandbox.network.allowLocalBinding` to `true`. The setting opens every localhost port to sandboxed commands, not only the port you had in mind.

**Symptom: a server on localhost is unreachable on Linux or WSL2.**
Cause: each sandboxed command gets a localhost of its own, separate from your computer's.
Fix: add a pattern for the command to `sandbox.excludedCommands`, so that it runs outside the sandbox with your access.

**Symptom: `resolved to a loopback address`.**
Cause: the proxy refused an allowed hostname that points to your own computer.
Fix: list the hostname's IP address and port beside the hostname in `sandbox.network.allowedDomains`:

```json
{
  "sandbox": {
    "network": {
      "allowedDomains": ["myapp.test:3000", "127.0.0.1:3000"]
    }
  }
}
```

To read the exact error from a failed command, press `Ctrl+O` to open the transcript viewer.